Tomás has a fresh project folder for a neighborhood book club app and wants to pull in Zoom's ready-made call screen. He needs to know which packages to add before writing any code.

The Zoom plugin for Claude gives two install commands for the Zoom Video SDK UI Toolkit, the set of pre-built video conferencing components:

```bash
npm install @zoom/videosdk-zoom-ui-toolkit
npm install react@18 react-dom@18  # Required peer dependency
```

The first command adds the toolkit itself under the package name `@zoom/videosdk-zoom-ui-toolkit`. The second adds version 18 of `react` and `react-dom`, which the plugin's guide marks as a required peer dependency, meaning packages the project has to install alongside the toolkit. Tomás runs both, keeping the `@18` suffix so that npm installs React 18.